An IT administrator at a furniture retailer, Tomasz, gets a message from a contractor: "Send me the key and secret so I can finish the setup." He manages the company's Zoom account but has never looked for these values and doesn't know which screen holds them.

The contractor means `ZOOM_SDK_KEY` and `ZOOM_SDK_SECRET`, the two required settings for the Zoom Cobrowse SDK. The first gives the SDK its identity, and the second signs SDK authentication. The Zoom plugin's Cobrowse SDK environment variables reference, in the `anthropics/knowledge-work-plugins` repository, gives one location for both. Tomasz opens the Zoom Marketplace, selects the Cobrowse/Contact Center SDK app, and goes to App Credentials. One visit to that screen yields both values. The reference also says `ZOOM_SDK_SECRET` belongs on the server side.